**Q: I'd love a mod that tells me when Claude Code's prompt cache is about to go cold. Does a mod have any view into that?**

It does. Claude Code 2.1.333 (November 30, 2026) added `promptCache` in two places for mods: `$.session.usage()` and `session.measure`. It reports three things:

- whether the prompt cache is warm
- when it expires
- why it last missed

For your idea, the mod could call `$.session.usage()`, read `promptCache`, and use the expiry to decide when to warn you. The last-miss reason serves a different need: explaining afterwards why the cache was not hit. Both require version 2.1.333 or later, which `claude --version` confirms.